Jest and pytest are the two test runners with hook recommendations in the claude-automation-recommender skill (claude-code-setup plugin). Jest counts as configured when `jest.config.js` exists or `jest` appears in package.json, and its test files show up as `__tests__/`, `*.test.ts` or `*.spec.ts`; the skill recommends a Claude Code PostToolUse hook that runs related tests after an edit. pytest counts as configured with `pytest.ini` or a `pyproject.toml` with pytest, with tests in `tests/` or `test_*.py`; the recommended PostToolUse hook runs pytest on changed files.